**When our admin turned on the unified HIPAA setup, she clicked through some agreement text. Is there a record of which version of that text she saw?**

There can be. The Compliance API activity `org_hipaa_full_configuration_enabled`, returned by `GET /v1/compliance/activities`, has an optional field named `acknowledgement_version_label`. It holds the version label of the acknowledgement text that the administrator was shown and agreed to while enabling the unified HIPAA configuration, which extends the HIPAA configuration to unified Claude, Claude Code cloud sessions and other cloud features. The field is absent when Anthropic enabled the configuration. It describes the acknowledgement only; the Business Associate Agreement has its own fields on the same activity, `baa_version_label` and `baa_content_hash`.